Commands meant for a Claude Managed Agents cloud sandbox can end up executing on a developer's own machine as well if the built-in agent toolset is registered with client-side code that runs tool calls. The component in question is the SDK session tool runner, offered in Python, TypeScript and Go. For a session on a cloud environment, `agent_toolset_20260401` must stay out of the runner. What does belong there is each custom tool, the application-executed kind, that the client answers, with none omitted.